**How does a transcript get permanently removed from a versioned customer-held bucket under Enterprise Frontier Safeguards? Is there a separate deletion role?**

The transcripts role can do it under a dedicated source identity. In the Amazon S3 Terraform setup file for Enterprise Frontier Safeguards (EFS) on Claude Platform, two statements require `aws:SourceIdentity` to equal `anthropic-efs-transcripts-removal`:

- `TranscriptsRemovalListsVersions` allows `s3:ListBucketVersions` for the prefix `transcripts/*`.
- `TranscriptsRemovalDeletesVersions` allows `s3:DeleteObjectVersion` under `transcripts/*`, which deletes a version permanently.

Only the role's named removal callers can assume it with that identity. The transcripts role's policy grants no `s3:GetObject` under any source identity, so the permission to list and delete versions comes without permission to fetch the transcript objects.